After changing her agency's inference provider, Dana noticed that the model list she had curated was gone, and that a policy choosing models for a group of staff needed another look.

This is expected in the Enterprise Admin Console: changing the inference provider clears the **Models** settings. Dana had switched Claude Desktop on 3P to Claude Models on Google Cloud (Anthropic managed), so whatever authentication method she uses, she re-enters the settings she still wants and updates any permission policy that selects models.

Unless she uses a helper script, an executable that prints a Google access token, she must add at least one full model ID under **Models**, such as `claude-sonnet-5-5`. That applies to in-app Google sign-in, gcloud sign-in and a credentials file. Model IDs are the same as on the Claude API. With a helper script, Claude Desktop finds the models.